**Q: How do I make Claude read-only for Microsoft 365?**

Block the write tools one by one. Write tools are the Microsoft 365 connector's tools that change content for members, such as sending email or editing files. On a Team or Enterprise plan, go to **Organization settings > Connectors**, open the menu in the **Microsoft 365** row, select **See details**, and set every write tool to **Blocked**. A blocked tool is unavailable to Claude through this connector for all members. The same step applies to write tools added to the connector later: set each of those to **Blocked** as well, so that Claude stays read-only.